**`rbac_group_grants_owner_access` and `rbac_group_owner_access_unconfirmed`**

`rbac_group_grants_owner_access` and `rbac_group_owner_access_unconfirmed` are error codes that the Claude API's beta Remove RBAC Group Member endpoint can return. Each comes with HTTP status 400 and appears as the value of `error.details.error_code` in the response body. The endpoint, `DELETE /v1/organizations/rbac_groups/{rbac_group_id}/members/{user_id}`, removes a User from an RBAC Group for Claude Enterprise organizations only. Groups that an identity provider provisioned (source type `"scim"`) cannot have their membership modified via the API.